Every time Daniel, a neuroscience graduate student, opens a new chat, he retypes a description of his mouse model and his electrophysiology setup. He also skims journal tables of contents by hand on Fridays, and when a new model launches he cannot tell whether it would help his analyses.

Working through AI Fluency for Scientists (beta) on Claude Academy, he would build three things, one for each chore. The first is a workspace where Claude already knows his research, so he stops explaining it. The second is an agent that finds the new papers in his field and reports to him every week. The third is a benchmark of five tasks that shows whether a new model is better at his own work. He makes these during the course, where most lessons are hands-on exercises in Claude.